**Org requires Trusted Devices, I run with `DISABLE_TELEMETRY`. Can I still use Claude Code Remote Control?**

Not with that variable set. In an organization that requires Trusted Devices, Remote Control, which lets you continue a local Claude Code session from a phone or browser, is unavailable as long as `DISABLE_TELEMETRY` or `DO_NOT_TRACK` is set.

The fix has two steps:

1. Unset whichever of the two variables you have set, which in your case is `DISABLE_TELEMETRY`.
2. If sessions still don't connect automatically after that, run `/config` in Claude Code and turn on **Enable Remote Control for all sessions**.

Where Trusted Devices isn't required, you can keep the variable and turn on the `/config` option, provided your Claude Code version meets the requirement for these variables.